`"refusal"` is the `stop_reason` that the Claude API returns when Claude declines a request for safety reasons. It is an exception to what structured outputs normally provide, which is a response that conforms to the supplied JSON schema. After a refusal, the output may not match the schema, so code should test for it before parsing.

```python
if response.stop_reason == "refusal":
    ...  # output may not match the schema
```